**A missing navigation entry for balances and spend caps**

Whether credits apply to a tenant decides what its administrators see in the navigation of Claude for Government's tenant admin area. If they do not apply, the entry for viewing credit balances and setting per-organization spend caps is absent. If they do apply, that entry can be shown. The entry that depends on this condition is the Billing tab.